Answer-key leakage occurs when the model under test in a Claude Platform eval can reach the ground truth, meaning the expected answers. The routes to check are a file in the sandbox, a checked-out repo, leftover commit history, a grader prompt that the model can see, and the open web if the model has search. Each route must be closed structurally. A "don't look" instruction in a prompt is not a defence.